Before a whiteboard session, a solutions architect at an events company asks what should happen between a customer clicking "schedule" and a meeting existing in Zoom, and how that fits into the whole system.

The high-volume meeting architecture in the Zoom plugin, a partner-built Claude plugin, has three parts: a command path, a webhook ingress path and a recovery path. Her question concerns the command path, which handles requests to create meetings:

```text
API Gateway
  -> Command Service
      -> Idempotency Store
      -> Token Broker
      -> Zoom REST API
      -> Outbox / Queue
```

Requests enter through the API Gateway and reach the Command Service, which uses four components. The Idempotency Store goes with the pattern's rule that every meeting-creation request carries an idempotency key. The Token Broker is the single refresher when token refreshes contend. The Zoom REST API and the Outbox/Queue complete the path.